Samir put a label on Claude's blocklist yesterday, yet Claude still reads a PDF that carries it. He manages Microsoft 365 for a company with offices on two continents.

Sensitivity label blocking, in beta for Claude Enterprise plans, depends on Microsoft's settings, because the Microsoft 365 connector can only block a Microsoft Purview label that Microsoft reports. He checks three areas:

- Files: turn on co-authoring for files with sensitivity labels and PDF support, plus video support if videos are labeled. Otherwise SharePoint may report no label, and Claude can read the file.
- Email: in Purview, include emails in the scope of each label to block on email.
- Multi-Geo tenants: run this command in each geo location.

```
Set-SPOTenant -EnableAIPIntegration $true
```

For the PDF, the file settings are the first place to look.